Jared Friedman, a partner at Y Combinator (YC), is quoted in Anthropic's Founder's Playbook on how today's YC startups build their codebases with AI-generated code. "A year ago, they would have built their product from scratch—but now 95% of it is built by an AI," he said. The playbook, a 2026 guide to building an AI-native startup, cites his remark as a case in point for its claim that founders can now ship what used to take an engineering team.